While drawing up the autumn maintenance calendar, the sole developer of a plant-care chatbot finds this value in an environment file and wonders how long it will keep working:

```
claude-sonnet-4-5-20250929
```

That ID is Claude Sonnet 4.5, and it was given an end date. Anthropic announced the model's deprecation on September 30, 2026, and scheduled its retirement on the Claude API for November 30, 2026, two months after the announcement. The recommended migration target was Claude Sonnet 5.5, whose model ID is `claude-sonnet-5-5`.

The calendar therefore needs an entry ahead of November 30, 2026, for changing the ID and testing the chatbot's requests on Claude Sonnet 5.5. The date in the announcement applied to the Claude API, which is where this chatbot sends its traffic.